**Q: I've written plenty of Node.js services, and I want one backend that receives Zoom webhooks and also makes Zoom API calls. Does the Zoom plugin describe a pattern for that?**

It does, under the name Rivet Event-Driven API Orchestrator. The `zoom-general` skill, in the partner-built Zoom plugin of Anthropic's knowledge-work-plugins repository, describes it as a Node.js backend that combines webhooks and API actions through Rivet module clients. The skills listed for it are `rivet-sdk`, `zoom-oauth` and `zoom-rest-api`. Although the backend handles webhooks, `zoom-webhooks` is not among the three. The linked file is `use-cases/rivet-event-driven-api-orchestrator.md`.